Sizwe Mutasa manages advertising for a plumbing company and has three worries. Money is going to searches that never bring customers, one ad seems not to be showing at all, and a video that once performed well may have been seen too often by the same people.

The listing for Windsor.ai for Paid Media, a Claude marketplace plugin, names a use for each. People use it, the listing says, to find search terms that waste spend and add them as negative keywords. It is also used to see why a campaign is limited by budget or why an ad is not running. And it is used to spot tired creatives from frequency. Sizwe can bring all three questions to the same chat, since the plugin works across his ad accounts from one conversation.